**Q: Mid-import, Claude Desktop on 3P is showing me MCP server commands with an Add button. That only saves them for later, right?**

No. When an export file has local MCP servers, Claude Desktop on third-party (3P) shows a dialog that lists up to five of them with their commands. Clicking **Add** makes the app try to start all the listed servers right away, so click it only if you recognize every command. If a message then says that a server couldn't start, close it and finish the import. Clicking **Don't add** lets the rest of the import continue. If the last screen lists **Local MCP servers not imported yet**, import the same file again to bring them in.